**Bare minimum: which fields make a valid user-defined tool for Claude?**

Three fields. A user-defined tool (a function of your own that you describe to the Claude API so that Claude can request it) requires a `name`, a `description`, and an `input_schema`. The `name` identifies the tool, the `description` is the text Claude uses to decide when to use it, and `input_schema` is a JSON Schema that describes the inputs the tool accepts.

```json
{
  "name": "search_database",
  "description": "Search customer orders. Call this when the user asks about an order.",
  "input_schema": {
    "type": "object",
    "properties": {
      "query": {"type": "string", "description": "Text to search for"}
    },
    "required": ["query"]
  }
}
```

None of the three is optional.